**Where does the environment key go in a TypeScript self-hosted Managed Agents worker: the client or the worker?**

Both. The environment key, generated in the Console on the environment's page, authenticates the client as `authToken`, and it is passed again as `environmentKey` to `EnvironmentWorker`, the class that polls for work and executes tools on your infrastructure. The class comes from `@anthropic-ai/sdk/helpers/beta/environments`. Its other options in the always-on setup are `client`, `environmentId`, `workdir` and `signal`, the last of which lets you cancel the loop.

```typescript
import Anthropic from "@anthropic-ai/sdk";
import { EnvironmentWorker } from "@anthropic-ai/sdk/helpers/beta/environments";

const environmentKey = process.env.ANTHROPIC_ENVIRONMENT_KEY!;
const environmentId = process.env.ANTHROPIC_ENVIRONMENT_ID!;
const client = new Anthropic({ authToken: environmentKey });
const ctrl = new AbortController();
process.once("SIGTERM", () => ctrl.abort());
process.once("SIGINT", () => ctrl.abort());

await new EnvironmentWorker({
  client,
  environmentId,
  environmentKey,
  workdir: "/workspace",
  signal: ctrl.signal
}).run();
```